**Pre-flight checklist for sweeping effort on a newly adopted Claude model**

Use this list after moving a Claude API application to a different model that exposes an effort parameter, and before sending any sweep traffic. A sweep runs one sample of requests at several values of `output_config.effort` and compares pass rate with cost.

1. **Look up the new model's default effort.** Defaults are not the same across Claude models, and the tokens allocated to a given level can change from one model to the next. The level chosen for the old model should not be copied across. The fresh sweep starts at the new model's own default.

2. **Write down the `thinking` setting the code sends.** It determines which effort levels the model accepts, and some settings reject the top levels with a 400 error. Check the model's thinking rules together with its list of effort levels, since the list alone does not show these restrictions. Remove every level that is invalid for the combination.

3. **List the tools each sample request can trigger.** Mark any that write, send, delete or otherwise alter real state. For those, redirect the replay to a scratch environment or replace the tool with a stub. If neither can be done, drop the unsafe requests from the sweep and record the omission. A production mutation is never an acceptable price for a measurement.

4. **Allocate one session per level.** A change of top-level effort in the middle of a session invalidates the prompt cache. The cost figures would then reflect the lost cache as well as the effort setting.

Start the sweep only when all four items are complete.